**What `data-consolidate` reports after applying fixes**

The `data-consolidate` skill in Anthropic's Claude for Manufacturing plugin applies a key correction only after the user approves it. Once approved fixes are applied, the skill has Claude list in its reply each mismatch class it applied, together with that class's count. The reply also notes that the verbatim values, the identifiers as originally recorded, are kept in the dataset's `_verbatim` columns, so that any of the applied fixes can be undone.